**Variables in the `.env` file of self-hosted Claude Managed Agents**

The Docker Compose stack of self-hosted Claude Managed Agents reads these variables from `.env`:

- `CMA_PG_USER` names the database's role, and the stack doesn't start without it.
- `CMA_PG_PASSWORD` is the database password.
- `ANTHROPIC_API_KEY` is your Claude (Developer) API key, which the server uses for model calls.
- `CMA_SERVER__API_KEY` is the server API key that your applications send.
- `CMA_STORE__CREDENTIALS_ENCRYPTION_KEY` encrypts the server's stored secrets.